# A good and a poor `description` in Agent Skills

A good `description` in the frontmatter of an Agent Skills `SKILL.md` file names the skill's functions and then the conditions that should trigger it:

```yaml
description: Extracts text and tables from PDF files, fills PDF forms, and merges multiple PDFs. Use when working with PDF documents or when the user mentions PDFs, forms, or document extraction.
```

The first sentence lists three concrete operations, and the second says when to use the skill. By contrast, `description: Helps with PDFs.` is a poor value, as it gives neither specific operations nor a trigger.